**Claude's weather display**

The weather display is a data display widget in the Claude apps that shows current conditions and forecasts for a specific location. It responds to direct questions such as "What's the weather in Tokyo?" and to casual ones such as "Should I bring an umbrella today?" or "What's it like in Denver this weekend?" The visual version is available on web and desktop only and requires web search to be enabled. In Claude for iOS and Android, the same weather information is provided as text in the conversation.